For months, a Ruby job at a catering company has printed each agent session's state as a plain word. On the day an operator halts the menu-costing agent, the job crashes at the line that reads the state.

The response shape changed. During a pause on a self-hosted Claude Managed Agents server, the `status` field of each session that hasn't ended is an object like the agent's own status, not a string. In C# and Go the field is named `Status`. The C#, Java, PHP, Ruby, and Rust SDKs can throw an error when code reads it, so the Ruby job needs to allow for that error during a pause.

This Python SDK loop reads the field safely:

```python
client = Anthropic()

agent = client.beta.agents.retrieve("agent_local_011CYm1BLqPXpQRk5khsSXrs")

for session in client.beta.sessions.list(agent_id=agent.id, include_archived=True):
    print(session.id, session.environment_id, session.status)
```